CREparser Deal Review is a connector listed in the Claude marketplace on claude.com, where an "Add to Claude" link lets a user add it to Claude. Its listing summarizes it in one line: "Cited reviews of rent rolls, T12s, OMs, loans and leases". In that line, T12s are T12 operating statements and OMs are offering memoranda, two of the document types behind a commercial real estate deal.